`next.origin` shows a Claude Code mod's `settings.read` hook whether Claude Code itself is the one reading settings. It matters when the debug log contains `settings.read: refused to the engine` and the reason shown in that line's parentheses also appears in your mod's code, which means your hook refused the request. The fix is to check `next.origin` and, whenever it shows that Claude Code is reading settings, have the hook return `{ value }` instead of a refusal.